Split filters and tag filters in the hillclimb `report.html`, the eval report of the Claude API skill, narrow the example rows that are listed. A split is `"train"`, `"val"` or `"test"`, and tags come from each example's ordered `tags` array. Under either filter, the `% (n/N)` figure agrees with the rows on screen, since every aggregate is computed from `examples[].results` at render time.